Porting a Claude tool from one language to another means switching to that SDK's way of declaring it for the beta tool runner, the helper that executes tools automatically. A Python version is a decorated function, marked `@beta_tool`, or `@beta_async_tool` if the async client is in use. A TypeScript version is a call to a helper function: `betaZodTool()` for a Zod schema, `betaTool()` for JSON Schema. A C# version pairs a schema with a delegate in a `BetaRunnableTool`.